**Q: Staging started failing right after I put `block_binding` inside the `thinking` object of our Claude API request. I figure the model version is too old for it. Should I upgrade?**

Check the headers before you change models. When the 400 reads `block_binding: Extra inputs are not permitted`, the request sent `thinking.block_binding` without its beta header:

```
anthropic-beta: thinking-binding-controls-2026-08-01
```

Add that header if your platform offers the thinking binding controls beta. If it doesn't, remove `block_binding` and handle thinking-signature errors with strip-and-retry: strip the thinking block that the error names and every thinking block after it, keep text and tool calls, and resend. Strip every thinking block if the history holds `role: "system"` messages or two same-role messages in a row.